CPU and memory are uncapped out of the box in the OpenShell sandboxes of the Claude Managed Agents quickstart in `anthropics/claude-quickstarts`. Flags such as `--cpu 2` and `--memory 4Gi` can be handed to `openshell sandbox create`, though acceptance does not prove they work: on rootless Docker lacking cgroup delegation, both are accepted and neither is enforced. To supply them, set `SANDBOX_CREATE_ARGS` when launching the start script, as in `SANDBOX_CREATE_ARGS="--cpu 2 --memory 4Gi" ./start.sh`.